After Anthropic's access to a Claude Enterprise Frontier Safeguards (EFS) Amazon S3 bucket is removed, transcripts and review files go on expiring, because the bucket, its lifecycle rules and its key are still there. Retained data remains for you to delete. The step is reversible, as a later apply with identical values brings the roles back. Read "Stop using your bucket" in the documentation beforehand, reuse the region and variables you applied with, and expect Terraform to warn about `-target`. The command is `terraform destroy` with `"-target=aws_iam_role.anthropic"` and `"-target=aws_iam_role.transcripts_and_review"`.